**Testing an embedded site with a custom connector**

A custom connector, one added to Claude by URL, lets a developer try an MCP App's embedded website before a directory listing exists. This works for a limited set of organizations, and not in every conversation.

1. Declare the origin in `frameDomains`.
2. Allow Claude to frame the site, computing the sandbox host for the test address, because the host derives from the server URL.
3. Add the server as a custom connector.
4. Start a conversation in the unified Claude experience on the web.
5. Ask Claude to open the view, naming the connector.
6. Allow the origins.
7. Confirm that the site renders.